A leftover search hit is a match for an old 0.x pattern that still appears after code has been upgraded to the `anthropic` Python SDK 1.x. Each one needs a stated reason for staying. Accepted reasons include `httpx` used for something unrelated to the SDK, a `Raw*` name, and `output_format=Model` given to a helper method, as in this call, which remains valid:

```python
client.beta.messages.parse(..., output_format=Order)
```